When several settings levels give Claude text to follow in a Claude Tag Slack channel, the nearest level does not replace the others. All of the contributing texts are joined, ordered from the broadest level onward. This differs from settings such as `model` or `enabled`, where the nearest level that sets a value decides. The additive setting is `settings.instructions`, readable through `anthropic_beta_claude_tag_slack_channel` in Anthropic's public beta Terraform provider.

```hcl
data "anthropic_beta_claude_tag_slack_channel" "applied" {
  id                = var.channel_id
  include_inherited = true
}

output "joined_instructions" {
  value = data.anthropic_beta_claude_tag_slack_channel.applied.settings.instructions
}
```